**`where.exe claude` as a PATH check for the VS Code extension**

`where.exe claude` diagnoses the Claude Code VS Code extension's Windows error `Could not locate the Claude CLI on PATH`. Run it in a new PowerShell window outside VS Code:

```powershell
where.exe claude
```

If no path prints, the CLI isn't on PATH and its install directory needs to be added. If a path does print, the entry comes either from the PowerShell profile or from a PATH change that VS Code hasn't picked up yet.